After an API key was revoked, a bike-share company's support tools kept failing quietly for hours. The tools are written in several languages, and the on-call engineer wants each one to raise an alert the moment the Claude API rejects its credentials.

An invalid, revoked or deleted key yields HTTP 401, which is not retryable. The class to catch changes name across the Anthropic SDKs more than most:

- Python, TypeScript and Ruby: `AuthenticationError`
- PHP: `AuthenticationException`
- Java: `UnauthorizedException`
- C#: `AnthropicUnauthorizedException`

PHP keeps the word "Authentication", while Java and C# switch to "Unauthorized", so swapping suffixes on the Python name gives the wrong class in those two languages. One gap matters for the alert: when no credential is configured at all, the Python and TypeScript SDKs fail before sending the request, and there is no 401 to catch.